**Design note: never treat "gone" as final in a claude.ai tag sync**

*Context.* Our service keeps a table of claude.ai project IDs and sets tags through the project tag endpoints (beta) with an Admin API key. The first draft dropped a row whenever a project looked finished. Two signals that it relied on are ambiguous.

*Signal one: `404`.* A project in the new projects experience can be protected with trusted devices, which restricts its use to devices that people registered as trusted. Our Admin API key has no device attached, so a request for that project's tags fails with exactly the `404` that a deleted project gives. The protected project still has its tags, and no API tells us which projects are protected.

Protection can outlast the policy behind it. When **Require trusted devices** is on (claude.ai, **Organization settings**, **Capabilities** page, under **Remote sessions**), a private project created on a trusted device can start out protected, and turning the setting off afterward leaves it that way. Finding the setting off today therefore doesn't rule protection out.

*Signal two: archived.* A classic project may be archived because it was upgraded. In that case its new work runs in an upgraded project in the new projects experience, under a different ID that our table may lack.

*Decision.*

- On `404`, mark the row "deleted or protected" and keep our record of its tags.
- For an archived classic project, mark the row "check for upgrade" and have a person confirm whether an upgraded project exists and supply its ID.
- Remove a row only after a person confirms deletion.